# Troubleshooting: the tagging script works at the office but gets `403` from a build server

**Symptom.** A script that sets project tags through the Claude Admin API (beta) succeeds on one machine and fails with status `403` on another.

**First step.** Print the whole response body. Errors from these endpoints use the standard error shape, and many `400` and `403` responses name the cause in `error.details.error_code`. Most other errors, including every kind of `404`, come without a `details` object. Whether a code is present separates the two explanations for a `403`.

**The code is `ip_not_in_allowed_range`.** Your organization has an IP allowlist, and the build server's address falls outside it. Send the request from an address that the allowlist permits.

**There is no code.** The Admin API key doesn't have the scope that this request needs. Check whether the build server is configured with a different key than the machine that works.

**If the status is actually something else.** Two neighboring failures are worth ruling out when environments differ:

- A `404` can mean that the build server's configuration dropped the beta header. Project tags endpoints require `ce-project-tags-2026-10-09` on every request.
- A `400` without an error code points at the request itself. The body or a query parameter is malformed, the request breaks the limit on tag keys in a request or on tags per project, or an ID is missing a prefix that the endpoint expects. The ID in a classic project's URL is an example of an ID without that prefix.